The certificate team at a shipping company handed Rafael a private key file that is locked with a passphrase. He has added the certificate and key paths for the desktop Claude app and wonders where the passphrase belongs.

When Claude Desktop on third-party (3P) connects to a gateway that requires mutual TLS (mTLS, where the device presents a client certificate), its sessions run on Claude Code and read the certificate and key from PEM files. Their paths are set as `CLAUDE_CODE_CLIENT_CERT` and `CLAUDE_CODE_CLIENT_KEY` in Claude Code managed settings. For an encrypted private key, Rafael also sets `CLAUDE_CODE_CLIENT_KEY_PASSPHRASE` in those managed settings.

He should know one limitation before he does so: the settings hold the passphrase in plain text, and the device's users can read it.